**Q: How does the claude-for-legal board-minutes skill determine what quorum is, especially if our charter doesn't say?**

The board-minutes skill in Anthropic's corporate-legal plugin tells Claude to check the charter and bylaws for the quorum requirement. If the charter is silent, Claude is to research the applicable state corporate law and find the default rule for that entity type. Whatever is confirmed gets recorded in the drafting notes, with both the authority it came from and a pinpoint, meaning the precise location of the rule within that authority. After the requirement is established, the skill has Claude confirm that quorum was present at the meeting.